**Shrinking a long Claude conversation on Bedrock: what's the setup?**

*A developer running marathon research sessions:* Is there a way to have Claude summarize the history on request when I'm on Amazon Bedrock, and what do I need to get right?

**Answer:** The feature is compaction on demand, which is in beta and limited to supported models on the `bedrock-runtime` endpoint. Call it through the InvokeModel API, not the Converse API.

Send the `compact-2026-09-04` beta with the request that asks for a summary. The response holds one `compaction` content block. From then on, any request that includes that block must send `compact-2026-09-04` again, in the same way as the first one. Attaching the beta only to the summary request is not enough.